Keeping Claude Enterprise consumption pricing predictable with a single admin, and without a finops function (a financial operations team), comes down to three commitments in Anthropic's teaching. The session that presents those commitments adds an update from the product team on cost management features, both those that had recently shipped and those planned to follow. That session is the on-demand webinar titled "Scaling Claude with Cost Controls."